# Choosing `otlpContentCapture` categories in Claude Desktop on 3P

By default, the OpenTelemetry export of Claude Desktop on third-party (3P) carries session metadata and leaves out message content. To add content, set `otlpContentCapture` to an array of categories, for example `["assistantResponses", "toolDetails"]`. Captured content goes only to the collector at your `otlpEndpoint`, and Anthropic does not receive it.

| If you want | List | Conditions |
| - | - | - |
| What users write | `userPrompts` | Brings more than prompts, as described below |
| Model response text | `assistantResponses` | Up to the content length limit |
| Tool input arguments, such as a web-search query string | `toolDetails` | |
| Tool output | `toolContent` | Up to the content length limit; requires traces |
| Inference request and response bodies | `rawApiBodies` | Up to the content length limit; Claude Code always redacts extended-thinking content |

`userPrompts` covers more than its name suggests. Besides user message text, it captures conversation titles and the names of users' projects. By default it also captures model responses, whether or not `assistantResponses` is in the array, and those responses include the messages that Claude sends partway through a task. A prompt from the Claude tab can also carry the user's time zone and local time, unless the **Location metadata** switch is off.

The category also has a gap. For some messages that people send, your collector gets no `user_prompt` event. Claude Desktop 5.11492.5 and later delivers the event for more of these messages, but you shouldn't rely on content capture alone to keep what people type.